`CreateDiagrams` is the tool named on the Claude marketplace listing for Coteach, a plugin that helps K-12 math educators make classroom-ready diagrams directly in Claude. It appears under the listing's Tools heading and is the only entry there. The identifier is written as a single word with a capital C and a capital D.